Detaching a Bundle from a Slack channel or workspace and then attaching it there again does not change the identifier of that attachment, called a Bundle Target: one pairing of Bundle and target always yields one identifier. That identifier is also unique, since two Bundle Targets never share it. It is an opaque String with the prefix `btgt_`, and the `anthropic_beta_claude_tag_bundle_targets` data source in the public beta Anthropic Terraform provider reports it as each item's `id`.

```hcl
data "anthropic_beta_claude_tag_bundle_targets" "stable" {
  bundle_id = "capp_..."
}

output "btgt_ids" {
  value = data.anthropic_beta_claude_tag_bundle_targets.stable.items[*].id
}
```